**Q: My wrapper adds MCP servers with `--mcp-config` and rebuilds the child's env. Sometimes those servers get stopped mid-session. Why?**

A missing variable can cause that. On a Claude Code self-hosted runner (public beta, Team and Enterprise plans), `CLAUDE_CODE_REMOTE_MCP_CONFIG` (v2.1.299 or later) is the path to a file in `CLAUDE_CONFIG_DIR`, the per-session config directory, holding the MCP servers the control plane delivered. The runner sets it along with `CLAUDE_CODE_REMOTE` and `CLAUDE_CODE_ENVIRONMENT_KIND`, and a wrapper that rebuilds the child's environment must carry all three over unchanged.

If `CLAUDE_CODE_REMOTE` reaches the child but either of the other two doesn't, the child stops the stdio, HTTP, and SSE servers your wrapper added with `--mcp-config` when an update of the delivered servers omits them.